Several versions of the same résumé, documents last opened years ago, and unclear files with names like "Document (3).docx" are typical items that call for the owner's decision in a Google Drive cleanup. They show up as duplicates, archive candidates and uncategorized files in the summary that Claude in Chrome produces after sorting. That summary from the browser extension also states what was organized and what was moved.